**Planning memo: one maintenance window, two changes**

To: platform on-call
Subject: new self-hosted Claude Managed Agents release, plus the GKE sandbox API move

We want to upgrade self-hosted Claude Managed Agents and also move its sandboxes from the Agent Sandbox `v1alpha1` API to `v1beta1`, which Google Kubernetes Engine (GKE) is phasing in through automatic upgrades. The cluster's GKE version decides how the two jobs fit together.

**Clusters older than 1.36.3-gke.1767000.** Complete the release upgrade on its own. Hold the `v1beta1` move until we are sure that we'll stay on the new release.

**Clusters at 1.36.3-gke.1767000 or newer.** Upgrade the server chart (`cma-server`) first. Then skip the upgrade guide's `helm upgrade` for the sandbox chart and follow the migration path for that GKE version. Below 1.37.2-gke.1325000, that path is to hold automatic upgrades and move immediately. From 1.37.2-gke.1325000, where GKE removes `v1alpha1`, the path is cluster recovery, and we must not begin with the move.

**What the operator needs in hand.** Whoever runs the move must have cluster administrator rights. Their Helm must be version 3, or version 4.1.1 or later. The server must already be running the latest release, and the operator needs the archive for that release, with its images pushed to our registry.

**Expected impact.** Sandboxes may fail at any moment from the GKE cluster upgrade until the last step of the move is done, so treat that whole span as the window. We will practice the full procedure on a staging cluster beforehand and schedule the production run for a time when few sessions are active.